# Design note: refetching local sessions without duplicating messages

**Problem.** Our dashboard periodically rereads active Cowork sessions from the Compliance API's local session messages endpoint, available to Claude Enterprise organizations, and merges each read into a cache. Our organization has a finite retention period.

**Key on `id`.** A message `id` stays stable while its turn is retained, which makes it a suitable merge key. `created_at` is not unique: messages reconstructed from one inference call share that call's timestamp.

**Take order from the response.** For the same reason, we record each message's position in the latest read and never re-sort by time.

**Expect the start of a transcript to change.** After a session's earliest calls pass the retention period, the transcript opens with a single `content_unavailable` placeholder, reason `retention_elapsed`, ahead of the retained messages. After every call has aged out, the endpoint answers 404 Not Found. That status also covers sessions that don't exist, sessions in organizations our key cannot read and sessions under zero data retention, so the dashboard labels it "not retrievable" without naming a cause. A 400 for a malformed session ID is logged as our bug.

**Don't flag compaction gaps as failed reads.** When the client rewrites or compacts its history, a marker appears and the transcript continues with the client's new content. Under finite retention, if that content includes assistant messages, it is withheld up to and including the last one, with a second marker saying so. Later user messages and the remaining session follow.

**Keep the cursor on a busy server.** A very large session may yield a 429 with `error.details.error_code` equal to `transcript_read_server_busy`. This is not an exceeded organization rate limit. The worker waits the `retry-after` seconds and repeats the request unchanged, same `page` included.